Claude Fable 5.2, Claude Opus 5.6, Claude Sonnet 5.6 and Claude Haiku 5.5 are the current models on Claude Platform, and they share a common set of capabilities. Each one accepts text and images as input and produces text as output. All four also have multilingual capabilities and support tool use, the mechanism that connects Claude to a developer's tools.